**Q: Claude Desktop's connection test says "Host key changed or not trusted," but the key is known and nobody has touched the server. How can that be?**

That message is how the connection test reports a host key failure when Claude Desktop uses its built-in SSH client rather than the device's OpenSSH client. It can mean the key changed or isn't trusted, but the built-in client also fails the check, even for a known key, when it can't run the `ssh-keygen` program.

See whether the device blocks `ssh-keygen`, for example with an application control policy. If it does, allow the program to run and try the SSH remote session again. On Windows, also confirm that `ssh-keygen.exe` is present on the device.